"Which titles sold best in March?" is a typical question for a comic book distributor's data assistant. To answer it, the current build attaches descriptions of every table in the warehouse, covering returns, shipping, artists, store accounts and dozens more, though the question involves only sales.

Agent Skills offers on-demand file access for exactly this case. The developer places each table description in its own file within a Skill, a directory on Claude's virtual machine, and references those files from the `SKILL.md` instructions. Running on `claude-opus-5-5`, Claude reads only the files that the current task needs. For the March question, that is the sales schema. The rest stay on the filesystem and cost zero tokens. A later question about returns would lead Claude to the returns file. In Managed Agents, the Skill is attached through the agent's `skills` array or loaded from a GitHub repository mounted on the session.